Two tool names, `search_products` and `cart`, make up the whole tool list of one grocery plugin in the Claude marketplace. Both are written in lowercase, and `search_products` joins its two words with an underscore. They belong to the Instacart plugin, whose listing describes it as "Groceries and more delivered as fast as 30 minutes" and offers it for adding to Claude.